Up to a day can pass before your key takes effect in a workspace that is already handling requests on Claude Platform or Claude Platform on AWS. Whatever is written in the meantime remains under Anthropic's key. A key attached ahead of a workspace's first request has no such gap, because it takes effect with that request. The difference explains Anthropic's recommendation to set up customer-managed encryption keys (CMEK) in a new workspace.